Priya runs a two-person shop that built a remote MCP app showing transit arrivals as a widget inside the chat. She wants it listed where Claude users can find it, and she would rather learn the review rules now than from a rejection.

The `mcp-server-dev` plugin in the GitHub repository anthropics/claude-plugins-official has a file for this. Its `build-mcp-app` skill, which adds interactive UI widgets such as forms and pickers to MCP servers, ships a reference called `directory-checklist.md`. The file is a pre-flight checklist to run before submitting a remote MCP app to the Claude connector directory. It states: "Each item is a hard review criterion." Priya therefore treats every row as required. She finds the file here:

```
plugins/mcp-server-dev/skills/build-mcp-app/references/directory-checklist.md
```